Hundreds of figures such as `USD 1,240` appear in the reference files of Anthropic's Small Business plugin, and none of them has to be rewritten. They illustrate shape and tone and are not output, so leaving them in USD is allowed. Someone adding a new example can pick any currency, with a mild preference for a mix across the plugin. Only what a skill emits for a real business falls under the plugin's currency and locale rule in `small-business/shared/currency-and-locale.md`.